**A test asserting that thread costs equal the session cost**

An assertion that the costs of all threads add up exactly to the session total is unsound in Claude Managed Agents (beta). Running-time cost is left out of every thread's figure, and separate rounding of each figure introduces further differences. Such a test should drop the equality check. For anything tied to the budget, the number to read is the session's `list_cost`, since enforcement uses it and not the `usage.list_cost` values returned when threads are retrieved.